**Running a prompt automatically in Claude Code**

To have a prompt fire on its own, whether repeatedly or one time at a chosen moment, first decide where it should execute. Inside a session you have open, `/loop` is one way, and this is the session-scoped kind. On your own machine, the Desktop app runs the Desktop kind. The cloud kind executes as a cloud session. Claude Code groups all three under the term scheduled task.